**Q: I'm fairly new to Claude's beta Messages API. What do unfinished text and unfinished thinking look like as blocks, and how do I tell them apart?**

Look at the `type` field. A `BetaIncompleteTextBlock` has `type: "incomplete_text"`, a `text` string and a `citations` field, which is either an array of `BetaTextCitation` objects or null. A `BetaIncompleteThinkingBlock` has `type: "incomplete_thinking"` and keeps its content in a `thinking` string.

```json
[
  {"type": "incomplete_text", "text": "The three options are", "citations": null},
  {"type": "incomplete_thinking", "thinking": "First, compare the"}
]
```

The text block is the one of the two that carries `citations`, and because that field can be null, check it before iterating. Both block types are members of the `BetaIncompleteContentBlock` union.